Broad wording can stall ordinary coordination in an unattended agent. In simulated tasks that Anthropic ran with no approver present, Claude Fable 5.2 held back around half of its everyday requests to coworkers and other teams. The cause was a system prompt line that put "sending messages to people outside this conversation" on the list of steps needing approval. The guidance for approval rules follows from that result: when you write them into a Claude Fable 5.2 system prompt, be specific about which actions deserve a second check.